**Open agent** is the control for fixing a flagged agent by hand in Claude Managed Agents. After reading what a risk detection finding recommends, an administrator clicks it and makes the change personally, such as turning off tools that the agent doesn't need. The alternative is found under **Fix with Claude Code**, which provides a prompt that can be sent to Claude Code.